**Set Workspace Rate Limits**

Set Workspace Rate Limits is a Claude API Organization endpoint that sets or clears rate-limit overrides for one rate-limit group in a workspace. It is a `POST` request whose path holds two identifiers, `workspace_id` and `rate_limit_id`. The same endpoint handles both actions, so it serves for putting overrides in place and for clearing them.

```
POST /v1/organizations/workspaces/{workspace_id}/rate_limits/{rate_limit_id}
```